Secret fields of a vault credential are never sent back by Claude Models on Google Cloud (Anthropic managed). The list of credentials in a vault is readable, however: `GET /v1/vaults/{vault_id}/credentials` returns it without those secret fields. The Google Cloud IAM permission for that request is `vaults.get`, which is part of `roles/claude.viewer`, so a person holding only the Claude Viewer role can see which credentials a vault contains.